A data analyst at an online retailer is designing a database table to hold records of flagged messages that her team pulls from the Claude API. She wants the column list settled before the first import runs.

Those records are compliance review cases, returned by the beta Get Review Case endpoint, `GET /v1/compliance/review/cases/{case_id}`. Each one is a record of messages that Anthropic flagged and sent to the organization to review. A 200 response includes these fields: `id`, `created_at`, `updated_at`, `enforcement_action`, `enforcement_actions`, `organization_id`, `workspace_id`, `policy_categories`, `status`, `transcripts` and `type`. The `type` field is set to `"compliance_review_case"`, which her import job can check to confirm what it received.

She needs no column for message text, because a review case lists messages by ID and doesn't include their content. The import job authenticates with an Admin API key that has the `read:compliance_review_cases` scope.